Copying an example was meant to save time for the developer of a bird-call identification app. The example lists the cases that Anthropic sends for review, but it is written for Claude API credentials, and the app reaches Claude through Claude Platform on AWS.

Samples for the beta Safety Cases API send Claude API credentials to `https://api.anthropic.com`. On Claude Platform on AWS, two things change in each one: the credentials become AWS credentials, and the base URL becomes any region's base URL. The same swap applies on Claude Models on Google Cloud (Anthropic managed), using Google Cloud credentials and the base URL without the workspace.

On either platform, the Compliance API must be on and the caller needs the IAM access for Safety Cases. The adapted sample is checked by listing Safety Cases. A 200 response shows that the caller can list them, and an empty list counts as success.